Why would an agent fail to list a correctly placed skill from a repository that the session clearly has? One cause is timing. In Claude Managed Agents (beta), skill discovery looks at repositories that are already mounted at session start, and adding one to a session in progress triggers no further scan of `.claude/skills`. So plan ahead: any GitHub repository whose skills the agent should discover needs to be present as a `github_repository` resource when the cloud sandbox session starts.